**Q: If I tell Claude to stop replying unless tagged, that only affects my own messages, right?**

No, it applies to the whole channel. In Claude Tag, sending this message turns off untagged replies:

```
@Claude only respond when someone @-mentions you.
```

It changes the channel's Respond automatically setting for everyone, and Claude confirms the change. You can also find that same setting in the channel's settings. One exception to keep in mind: some organizations limit who is able to change a channel's settings. If yours has done so, ask the person who manages Claude Tag for that channel.